What an application's code intends for prompt caching and what its Claude API traffic reports are separate pieces of evidence, and a cost profile gathers both. The intent is found by searching the request-building code for existing breakpoints, which are marked with `cache_control`. The observed result comes from two usage fields: `cache_creation_input_tokens` for tokens written to the cache and `cache_read_input_tokens` for tokens read from it.